**Same custom Skill, two claude.ai accounts, different results**

*My friend at another company and I uploaded the same Agent Skill to claude.ai. Its script fetches a web page. Hers gets the page and mine doesn't. Did I break the upload?*

The upload may be fine. On claude.ai, how much of the network an Agent Skill can reach is not fixed. User or admin settings decide it, and a Skill might end up with full access, partial access, or none. Two people running an identical Skill can therefore see different outcomes when it tries to go online. Compare the settings that apply to each account, and ask your admin if you don't control them. The support article "Create and edit files with Claude" has more detail on these settings.